**What was the Scribe skill in the Zoom plugin for Claude actually checked against?**

The Zoom plugin is a partner-built Claude plugin in the anthropics/knowledge-work-plugins repository, and its Scribe skill includes a reference called "Samples Validation". That reference names four kinds of material it was validated against:

- the official quickstart repository, https://github.com/zoom/scribe-quickstart/
- the official docs pages under `docs/ai-services/`
- the AI Services OpenAPI inventory at `api-hub/ai-services/methods/endpoints.json`
- two Zoom blog posts, `introducing-zoom-ai-services` and `voice-insights-modernize-customer-support-with-scribe`

The blog posts are listed as context, and the reference does not treat them as authoritative API documentation.